Health, race, ethnicity, religious beliefs, politics, gender identity, and similar areas share a treatment: a user can mention them in conversation, yet under the default settings they are not saved for later. Anthropic classes these as personal or sensitive subject matter. Keeping them out of storage is the default behavior of Claude's memory, described on August 25, 2026, and it holds until the user chooses to change it in Memory settings.